**If the server cancels a call, does my handler stop too?**

No. With Claude Managed Agents async tools, the server can close a call and write its error result while your code keeps running. Don't start a call that already has a result or whose thread has terminated, and check for a result before each irreversible step. For a subagent's call, a copy of the closing result usually reaches the primary thread's stream, sometimes ahead of the call's own event, so record results as they arrive. In Python:

```python
closed: set[str] = set()

def note_result(event) -> None:
    if event.type == "user.custom_tool_result":
        closed.add(event.custom_tool_use_id)
```

Test whether the call's ID is in `closed` before acting. A self-hosted worker can still run a closed call, so a close doesn't reliably prevent the action there.